The Claude Files API, which uploads files for use in Messages API requests and is out of beta, does not charge for its file operations: upload, list and delete are free. Cost arises when a file's content is used in a message, where it is billed as input tokens. Uploading a PDF report is free, for example, while asking for a summary of it in a Messages API request is billed that way.